A logistics company runs its dispatcher assistant through Amazon Bedrock's Messages API. Shift-long conversations get too big, and the team wants to condense them at each handover.

On-demand compaction lets the application pick that moment: a request with the `compaction` parameter returns a signed summary block to send in place of earlier messages. It is a beta, named `compact-2026-09-04`. On Amazon Bedrock's Messages API it supports Claude Fable 5.1, Mythos 5.1, Fable 5, Mythos 5, Opus 5.5, Opus 5, Opus 4.8, Opus 4.7, Sonnet 5.5, Sonnet 5, and Haiku 5.5.

That list is shorter than the Claude API's. Claude Fable 5.2, Mythos 5.2, Opus 5.6, Sonnet 5.6, Opus 4.6, and Sonnet 4.6 are not on it, so the team should check the dispatcher's model first. Bedrock's `bedrock-runtime` offering has a separate list.